**Architecture and Key Files templates (claude-md-improver)**

Architecture and Key Files are two CLAUDE.md sections templated by the claude-md-improver skill in Anthropic's claude-md-management plugin. Architecture describes the project structure as a directory tree, with a comment giving each directory's purpose, so Claude understands where things live. Key Files is a bulleted list of important file paths that Claude should know about, each followed by its purpose.

````markdown
## Architecture

```
<root>/
  <dir>/    # <purpose>
  <dir>/    # <purpose>
  <dir>/    # <purpose>
```
````

```markdown
## Key Files

- `<path>` - <purpose>
- `<path>` - <purpose>
```